**Asking for input without shared storage or stateful load balancing**

An operator who runs several instances of a Model Context Protocol (MCP) server may want those instances to ask users for more information partway through a client request, without adding shared storage between instances or making the load balancer stateful. The 2026-07-28 specification makes this possible: the server responds by asking for input, and the client's retry carries everything the server needs to finish. The standardized pattern behind this design is Multi Round-Trip Requests (MRTR).